To declare that a state-updating action in the email-agent demo (anthropics/claude-agent-sdk-demos) requires a string parameter called `name`, a developer writes a `parameterSchema` of type `'object'` and lists `'name'` under `required`. The schema sits alongside `id`, `name`, `description` and `icon` in an exported `config`, inside a TypeScript file such as `update-my-state.ts` in `agent/custom_scripts/actions/`. That `config` is typed as `ActionTemplate`.

```typescript
import type { ActionTemplate } from '../types';

export const config: ActionTemplate = {
  id: 'update_my_state',
  name: 'Update My State',
  description: 'Update the state and show component',
  icon: '📝',
  parameterSchema: {
    type: 'object',
    properties: { name: { type: 'string', description: 'Item name' } },
    required: ['name']
  }
};
```